A release manager preparing a training session wanted an example of a build problem that nothing warns you about, where the only hint is that a run ended too quickly.

The fictional test fixture INC-2009 in Anthropic's oncall-kit repository shows this kind of silent failure in continuous integration (CI). In the invented thread, Jordan Lee writes: "trunk build finished suspiciously fast — whole suites look skipped. no alert fired that I can see." A person noticed the problem, and no alert was seen to fire.

Dan Kovac investigates and reports: "root cause: skip-filter over-match; third occurrence." The filter that decides which tests to skip matched more than it should have, and the problem was recurring. The fix is a revert, which Dan asks Jordan to carry out. The manager could present INC-2009 as an illustration only, since its people and events are made up.